Claude Code is Anthropic's product for agentic coding. Anthropic's coding solutions page (claude.com/solutions/coding) says that it brings the Fable 5.1 model to the developer's terminal. Anthropic describes it as having "deep codebase awareness" and as able to edit files and run commands directly in the developer's own environment. The page introduces it with the invitation "Explore agentic coding with Claude Code."